A freight company's dispatch assistant gives Claude a fixed token allowance for reasoning about routes. The team plans to move the service from one cloud to another and wonders whether the allowance setting will still be offered.

That setting is extended thinking, configured with `budget_tokens`. It's stable on the Claude API, Amazon Bedrock (including bedrock-runtime), Claude Platform on AWS, Claude Models on Google Cloud (both Anthropic managed and Google managed) and Microsoft Foundry. A move among those platforms keeps the team on stable support.

The model needs a check too. Extended thinking is supported on these five:

- `claude-mythos-preview`
- `claude-haiku-4-5-20251001`
- `claude-opus-4-6`
- `claude-sonnet-4-6`
- `claude-opus-4-5-20251101`

Because extended thinking is deprecated, the team should treat it as the option for cases where adaptive thinking isn't available.